**Q: How is the JSON for Claude Code's `--agents` flag laid out? In my Markdown subagent files the instructions go in the body, but JSON has no body.**

The JSON is one object. Every top-level key is an agent's name, and the value under that key is the agent's definition. Don't begin a name with `-`. Inside the definition, the `prompt` field holds the system prompt and is equivalent to the Markdown body of a file-based subagent:

```bash
claude --agents '{
  "debugger": {
    "description": "Debugging specialist for errors and test failures.",
    "prompt": "You are an expert debugger. Analyze errors, identify root causes, and provide fixes."
  }
}'
```

In this example, `debugger` is the agent's name, and the `prompt` string is the text you would have written below the frontmatter in a file.